**Q: Total beginner question, sorry. I keep reading that Claude can loop over my tools in Python without coming back to the model each time. Does that work in every Claude API and with every model?**

No on both counts. That capability is called programmatic tool calling, and it is offered through the Messages API. Managed Agents does not have it. Model support is also selective: only certain Fable, Mythos, Opus, Sonnet, and Haiku models are listed, and the Mythos entries vary by platform. Claude Sonnet 5.6 and Claude Opus 5.6, for example, are supported on all four platforms that carry the feature. Your request also needs the code execution tool at version `code_execution_20260120` or later.